Three bolder versions of her experiment are on the screen, and Lucía, a pharmacologist, thinks one is promising, one too expensive and one beside the point. Her instinct is to copy the good one and close the chat. The "Think more ambitiously" exercise in the Claude Academy course AI Fluency for Scientists (beta) has another step after Claude responds. She reads the response and imagines that someone she works with had suggested these ideas. She then considers what feedback she would give that person: what she would push back on and what she likes. Lucía gives that feedback to Claude, including her objection about cost, and sees what it says in reply.